`client.beta.memory_stores` gives access to memory stores for Claude Managed Agents on Amazon Bedrock (beta); TypeScript spells it `client.beta.memoryStores`. It is one of three resources that the SDK supports on Amazon Bedrock, alongside agents and sessions:

```python
client.beta.agents
client.beta.sessions
client.beta.memory_stores
```

Where another Claude Managed Agents guide shows a different name, these names are the ones to use on Amazon Bedrock.